Two outcomes are possible when a workspace is unable to run Claude Managed Agents sessions because it has switched off Anthropic Human Review, in which Anthropic's reviewers look at automated safety findings. In some workspaces, creating or messaging a session goes through, and the failure appears once the session runs. The usual outcome is a 400 error carrying the code `workspace_human_review_disabled`.